Lena, a QA engineer, asked Claude Code to update a test helper and then watched the conversation drift into restructuring tests she wanted left alone. A colleague told her that she could go back to an earlier moment, but she does not know where that control lives.

There are two ways to open the rewind menu in Claude Code. She can press Esc twice, or she can type the command:

```
/rewind
```

From the menu she picks the point in the conversation to return to, which in her case is the turn before the restructuring began. Rewinding rolls the conversation back to that point along with the file changes Claude made along the way. Lena had nothing to configure in advance, since the checkpointing that makes this possible is automatic.